R8 and R9 are two of the 12 eval tasks used in the StockPilot workshop, a Code with Claude 2026 session in which participants decompose an inventory agent for an outdoor-gear retailer. R8 is the promo-month forecast, and its business question is "Do we under-stock the promo?" R9 is the weekly report, where the outcome at stake is that leadership gets a usable report.